A promise that a prospect's statements are coming is not enough to start work on them. Claude is instructed to hold until the advisor has really provided the material, which can be pasted text or files in PDF, CSV or screenshot form, and making up holdings to cover a gap in the meantime is forbidden. These rules govern the upload path of the prospect-intake skill in Claude for Financial Advisors, a plugin from Anthropic.